**`/code-review` and `/deep-research` in Claude Code 2.1.218**

`/code-review` was changed in Claude Code 2.1.218 to run as a background subagent. As a result, review work no longer fills the user's conversation, and the command keeps stacked slash commands as its review target. `/deep-research` changed in the same release: it starts only when invoked manually, and Claude no longer launches it on its own.